**What JSON should a Claude Code hook print to get an "are you sure?" prompt before a model change?**

Have a PreModelSwitch hook (Claude Code v2.1.251 or later) return a `hookSpecificOutput` object with `permissionDecision` set to `"ask"`. The text in `permissionDecisionReason` is displayed in the confirmation prompt:

```json
{
  "hookSpecificOutput": {
    "hookEventName": "PreModelSwitch",
    "permissionDecision": "ask",
    "permissionDecisionReason": "Switching now re-sends about 180k tokens to the new model. Continue?"
  }
}
```

The token figure in that message is taken from `context_tokens`, the hook input field that counts the tokens the next request re-sends as its prompt. Only `/model` in an interactive session can display this prompt. With `-p`, `/config`, `set_model` requests, and other surfaces, Claude Code refuses the switch instead.